**How many service accounts fit on one page?**

A page of service accounts from the Claude API holds 20 results by default, and a caller can ask for any page size from 1 up to 100. An organization with more than 100 service accounts therefore needs several requests to list them all. The page size is controlled by the optional `limit` query parameter of the beta List Service Accounts endpoint.

```
GET /v1/organizations/service_accounts?limit=100
```